**Do I have to pick between giving Claude tools and letting it think? My plan was one request for planning and a separate agent for the tool calls.**

No, one Claude agent can use thinking and tools together. Thinking is the work that Claude does before it answers, and in a tool-using agent Claude can reason after one tool call and before the next. Anthropic's example "Build an agent that thinks across tool calls" builds such an agent, a small one for inventory.

Agent work is among the tasks where thinking helps most, because the result depends on steps. One requirement comes with the combination on the Claude API: during a tool loop, store the thinking blocks from each response and send them back.